`context_token_threshold` was the key inside the tool runner's `compaction_control` argument that set the compaction threshold in the `anthropic` Python SDK 0.x. In 1.x, which uses server-side compaction (beta `compact-2026-01-12`), the number carries over as the `value` of the `trigger` in a `compact_20260112` edit. The Claude API's minimum for it is 50,000 input tokens, and lower thresholds have to be raised to that.

```python
# For an old context_token_threshold below 50,000
runner = client.beta.messages.tool_runner(
    ...,
    betas=["compact-2026-01-12"],
    context_management={"edits": [{"type": "compact_20260112", "trigger": {"type": "input_tokens", "value": 50_000}}]},
)
```